Rotating a key is unnecessary when the code calling Claude holds a short-lived access token in place of a key, and so are creating and copying one. Three of the four Claude API authentication methods work this way, each limiting its token to one workspace, while the fourth, the Developer API key, is a secret you create yourself. The keyless three are CLI sign-in, Workload Identity Federation and App Attest.